**Diagnosing a server-managed settings fetch on one machine**

When one developer's Claude Code seems to be missing the organization's server-managed settings, which clients fetch from Anthropic's servers, several explanations are possible. The fetch may have failed, perhaps with a cached policy still in force. It may have been skipped, it may still be running, or the organization may have nothing configured. The settings may also have loaded normally. On Claude Code v2.1.248 or later, the developer can tell these cases apart, and see the failure cause or skip reason, by reading the `Managed settings (remote)` line from `claude doctor`.